For Claude Opus 4.6, the `speed: "fast"` setting stopped having an effect on June 29, 2026, when fast mode was removed for that model. Claude API requests to `claude-opus-4-6` that included the setting did not return an error. They ran at standard speed and were billed at standard rates instead of premium pricing. The response field `usage.speed` reported the speed used. Continuing with fast mode required a migration to Claude Opus 4.8.